Each time Obi, a data engineer, launches Claude Code on Amazon Bedrock, a notice about a model appears and the session runs on an older version than he expected. He has never fixed a model version in his configuration.

Claude Code checks at startup that the AWS account can use the models it plans to run. With no pin set and the default model unavailable in the account, it shows a notice and uses an earlier model version for that session. If the account offers no Opus version at all, it uses a Sonnet model.

Obi has two ways to stop the notice. He can enable the model that the notice names, or he can pin a version of that model. For an Opus notice, a pin looks like this, using an ID his account can invoke:

```bash
export ANTHROPIC_DEFAULT_OPUS_MODEL='us.anthropic.claude-opus-4-8'
```